Every time Claude Code finishes a hands-off job on his inventory service, Kofi tries to remember to run the test suite himself. Some evenings he forgets and finds the failures the next day.

The setup he needs is Claude Code's auto mode paired with a stop hook that runs his tests. Auto is the permission mode in which Claude runs on its own while a separate classifier model reviews most actions beforehand. That classifier checks intent only and won't notice code that doesn't work. The stop hook fills the gap by acting once Claude finishes. The two split the work: auto mode watches what Claude is trying to do while it runs, guarding intent before most actions, and the stop hook confirms afterward that the code actually runs, guarding correctness.